**Q: We don't use DocuSign at my shop. How would an offer letter from Anthropic's Small Business plugin get to the candidate, and do I see it first?**

Without DocuSign, the plugin's hiring-screener skill has Claude produce the letter as DOCX and PDF files, and you send them yourself. With DocuSign connected, the letter is routed for signature. In both cases the owner approves the exact document and the recipient before it goes anywhere.

The skill also tells Claude not to send an offer until the owner has confirmed the numbers in it. Its reasoning is that an offer letter is a commitment, and a wrong rate in writing is "a conversation nobody wants to have twice."